Anthropic's datapack-builder skill (investment-banking plugin, financial-services GitHub repository) includes data accuracy items in the checklist that Claude completes before delivering a data pack, a standardized Excel workbook of financial data. All numbers must trace to documents, URLs or data servers. All calculations must be formula-based, with no hardcoded calculated values, and subtotals and totals must be verified. The balance sheet must balance (Assets = Liabilities + Equity), and the workbook must contain no `#REF!`, `#VALUE!` or `#DIV/0!` errors.